**Jobs run every 20 minutes; which cache setting fits?**

*Hello! My Go worker sends the same long system prompt to the Claude API roughly every 20 minutes. I copied `NewCacheControlEphemeralParam()` from an example. Is there a longer-lived variant?*

There is. The TTL (time to live) of a prompt cache entry depends on the `CacheControl` value you set. The helper you copied gives the default of 5 minutes, which is shorter than your interval. A struct literal with the `TTL` field selects 1 hour:

```go
// 5-minute TTL (default)
CacheControl: anthropic.NewCacheControlEphemeralParam(),

// 1-hour TTL
CacheControl: anthropic.CacheControlEphemeralParam{TTL: anthropic.CacheControlEphemeralTTLTTL1h},
```

After switching, look at `resp.Usage.CacheReadInputTokens` and `resp.Usage.CacheCreationInputTokens` on the next run to verify hits.